**Which close codes refresh the token and which just reconnect**

Only one close code leads to a token refresh: 1008, handled as an auth error.

```javascript
case 1008:
  console.log('Auth error - refreshing token');
  refreshTokenAndReconnect();
  break;
```

A lost connection, code 1001 or 1006, calls `scheduleReconnect()`. The `default` branch makes that same call for any unlisted code, after logging an unexpected close with its code and reason. A normal close, 1000, produces a log line and nothing more. This routing is the `switch` inside `ws.on('close', (code, reason) => ...)` in the error-handling example of the Zoom plugin's WebSocket connection reference, in Anthropic's knowledge-work-plugins repository.